Attribute access no longer fetches the body of a raw response in the `anthropic` Python SDK 1.x, even on the sync client. For a value `r` returned by a `.with_raw_response` call, the text form gains parentheses, and the content form gains parentheses and a different name. So `r.text` is rewritten as `r.text()`, and `r.content` is rewritten as `r.read()`. Parsing was already a method call, which means synchronous `r.parse()` reads the same before and after the upgrade from 0.x.